A portfolio manager reading a draft note on a utility sees a per-share value built from future cash flows but cannot tell which discount rate or long-run growth produced it. The report structure in Task 5 (Report Assembly) of Anthropic's initiating-coverage skill, found in the equity-research plugin of anthropics/financial-services, requires those inputs on the page. Its DCF (discounted cash flow) Analysis section runs 300-400 words and explains the methodology along with three key assumptions. WACC, the weighted average cost of capital, comes with a calculation breakdown. Terminal growth comes with a rationale, and terminal margin comes with a justification. The section also discusses the sensitivity analysis and states a DCF value per share. A report that follows this structure shows the manager each assumption and the reasoning behind it.